**Go/no-go card for the shutdown window**

Use this card when one install (a cluster or host running the tunnel stack) leaves a Claude Enterprise MCP tunnel and another install stays. It covers the moment between the test call and the stop.

**Gather the signal.** After an organization member asks Claude to use one of the connector's tools, you have 2 minutes to read the proxy log. Point the command at the remaining install's cluster context, name and directory.

```bash
# Docker Compose
docker compose logs --since 2m mcp-proxy | grep "request completed"

# Helm
kubectl -n mcp-tunnel logs -l app.kubernetes.io/component=gateway \
  -c mcp-proxy --prefix --tail=-1 --since=2m | grep "request completed"
```

Match the connector's hostname in `request_host`, then read your MCP server's response in `status`.

- **Go:** `200` or `202` at the time of the request, on a remaining install.
- **Not a fault:** `401` before sign-in is normal.
- **No-go:** any other status, or no line for the call, means finding where the request failed.

**On go, with Docker Compose.** From the departing install's deployment directory, run `docker compose stop tunnel-client && docker compose down`, and remove any daily renewal of this install from the host's schedule. If `docker compose ls -a` shows other projects from the directory, run the stop command again for each, adding `-p <name>` after both uses of `docker compose`.

**On go, with Argo CD or `kubectl apply` (including Kustomize).** Follow the Helm stop commands, which scale the deployment to zero and wait for the gateway pods to be deleted, but omit `helm uninstall` and the preceding `&&`. Argo CD needs automated sync turned off first. With the pods gone, delete the install's Application (Argo CD) or the resources in its manifests (`kubectl apply`).